Roofing crews cannot work in bad weather, so a contractor's scheduling bot looks up current conditions at each job site. The temperature unit is optional, and the developer wants Claude to see one call that sets it and one that skips it.

On the Claude API, the `input_examples` field of a tool definition carries such sample inputs, with no beta header:

```json
{
  "name": "get_weather",
  "description": "Get the current weather for a location",
  "input_schema": {
    "type": "object",
    "properties": {"location": {"type": "string"}, "unit": {"type": "string", "enum": ["celsius", "fahrenheit"]}},
    "required": ["location"]
  },
  "input_examples": [{"location": "San Francisco, CA", "unit": "fahrenheit"}, {"location": "New York, NY"}]
}
```

Only `location` appears in `required`, so both examples fit the schema. The San Francisco example includes `unit` with a value from the `enum`, and the New York example leaves it out. Both also display the "City, ST" format. An example with a few flat values adds about 100 prompt tokens.